**How do I decide whether the Bedrock streaming change in `anthropic` 1.x for Python actually affects my app?**

Find every reference to `amazon-bedrock-invocationMetrics` and see what the code does with the frame. On 1.x the SDK skips stream event types it doesn't know, so that frame never reaches you, and there are two outcomes.

If the code only filtered the frame out, you lose nothing and can delete the filter. If the code consumed the invocation metrics, for logging or reporting for instance, it loses that data on 1.x. Raise that with whoever owns the feature as a decision in the upgrade, and open an issue, which is what the SDK asks of users who depended on those metrics.